"If my team gets smaller, am I going backwards?" A mobile engineering manager asks her mentor this after a reorganization. The assumption behind her worry is named in the listing for "Back to Individual Contributor (IC)", a guest lecture on Anthropic's claude.com site scheduled for December 17, 2026. It says that "Engineering leadership is commonly equated with managing people, and a bigger team is often seen as progress." Against that background, the listing calls the path of its speaker, Ryan Law, "a less common route": he moved from Head of Engineering at Grab back to an individual contributor (IC) role, one without a team under him. Her mentor can point her to the one-hour session, 5:00 to 6:00 PM PT, where Law speaks for himself and not for Anthropic.